**Undeclared origins in an MCP App view's allowed list**

A developer inspecting what Claude allowed for an MCP App view may find origins that were never declared for it. Such origins can appear because the connector's listing in the Connectors Directory allows them. Two conclusions follow. First, leaving an origin out doesn't reliably stop the view from framing it. Second, depending on an undeclared origin is unsafe, since Claude can confine a view to what was declared. Any site that the view puts in an `<iframe>` should therefore have an entry in `_meta.ui.csp.frameDomains`.